**Querying a time window of compliance activity**

Fetching activities from a particular period in Claude's Compliance API means giving `GET /v1/compliance/activities` a lower bound, an upper bound, or both, written as RFC 3339 date-times. For the start of the window, use `gte` to include activities created exactly at that time or `gt` to take only later ones. For the end, `lte` includes the cutoff and `lt` stops just before it. All four are optional fields of the `created_at` object, so an inclusive start bound is `created_at.gte`.